# Decision guide: which MCP server fits your need in Claude Code?

Claude Code gains new abilities when you connect MCP (Model Context Protocol) servers, which link it to outside tools and services. The MCP ecosystem includes servers for many common development tools. Start from the job you want done and read across to the server.

| If you want Claude to... | Connect |
|---|---|
| Discover and fix bugs logged in Sentry automatically | `sentry-mcp` |
| Automate a browser for testing and troubleshooting | `playwright-mcp` |
| See Figma designs | `figma-context-mcp` |
| Access Confluence and Jira | `mcp-atlassian` |
| Scrape the web | `firecrawl-mcp-server` |
| Post Slack messages or reply to specific threads | `slack-mcp` |

## Telling similar choices apart

**Two servers relate to the web.** Pick `playwright-mcp` when the goal is browser automation, for testing or for troubleshooting. Pick `firecrawl-mcp-server` when the goal is web scraping.

**One server covers two products.** A team that keeps tickets in Jira and pages in Confluence can reach both through `mcp-atlassian`.

**A bug can be approached from different places.** When the bug has been logged in Sentry, `sentry-mcp` is the server that lets Claude discover and fix it. When troubleshooting calls for driving a browser, `playwright-mcp` supplies that capability.

**Designs and messages have their own servers.** A design stored in Figma is exposed to Claude by `figma-context-mcp`. A message that should appear in Slack, whether as a new post or as a reply in a particular thread, goes through `slack-mcp`.